A genealogy hobby site wants to compare several models on turning old parish records into readable family timelines. Before scheduling the test, its developer needs to know which candidates might be held up by eligibility rules on AWS.

Amazon Bedrock sets access criteria separately for each Claude model. Six are open to all Amazon Bedrock customers:

- Claude Fable 5.1
- Claude Fable 5
- Claude Opus 4.8
- Claude Opus 4.7
- Claude Sonnet 5
- Claude Haiku 4.5

For any Claude model outside this list, the criteria appear on the Amazon Bedrock model access page in the AWS console, and the developer checks there first. Two conditions still apply to a comparison run through Claude in Amazon Bedrock: the AWS account needs model access enabled for each model it will use, and region availability is a separate thing to check.